**A proof request came back 400 during verification. I'd call that a flaky API call and retry, agreed?**

Not when the request was for an event the Activity Feed served you. `axt-verify`, Anthropic's open-source verifier for the Access Transparency transparency log (beta), counts an inclusion proof refused with `400`, `401`, or `403` for such an event as a verification failure and exits with status `1`. An inclusion proof is the evidence that an event is committed at its position in the log. The same status results when a proof does arrive but is for a `leaf_index` other than the one requested. Handle either case as a security finding rather than a transient error: keep the state file and the output, and report it to your Anthropic account representative or Anthropic support.